**What sort of unresolved issues should a `/fto-triage` memo list for each patent?**

The `fto-triage` skill in the ip-legal plugin of Anthropic's claude-for-legal repository gives five examples:

- Is the patent enforceable, considering whether the assignee has been named, standing issues, inventorship defects and recorded assignments?
- What did the applicant say about a term during prosecution, and does that limit the claim?
- Has the claim been through an IPR (inter partes review) or reexamination, and what did the PTAB (Patent Trial and Appeal Board) say about scope or validity?
- Is a license already available through a standards pool, patent marking or an open patent non-assertion commitment?
- What is the assignee's real-world enforcement history?

A full freedom-to-operate study would answer these; the triage only lists them.